**`/mcp` and `claude mcp list` for repeated `No such tool available` errors**

`/mcp`, run inside a Claude Code session, and `claude mcp list`, run in your shell, both let you check an MCP server's status. Use either one when calls to that server's tools keep failing with `No such tool available`, the error for a tool name that isn't in the session's tool list. If the check shows that the server failed, reconnect it from `/mcp`.

```text
claude mcp list
```